Keepers at an aquarium need write access to feeding logs from Claude Enterprise, so the developer adds `docs:write` to the planned scope list. The MCP server, reached through an MCP tunnel, names only `docs:read` when it rejects an unauthenticated request.

That mismatch matters under **Tunnel OAuth configuration**, the connector setting that holds the OAuth values, when it uses dynamic client registration. Claude registers the scopes that the MCP server's `401` response names. Only if the `401` names none does Claude register the ones in `scopes_supported` of the server's protected-resource document, `/.well-known/oauth-protected-resource`. Each scope in **Requested scopes** has to be among those registered, and here `docs:write` isn't. The developer therefore uses the aquarium's own OAuth client, leaves **Registration endpoint** blank, and gives the client ID to the Owner. The scope list can't be changed after the connector is added.